**Q: What quality bar does plugin-dev set for slash commands I plan to distribute? I only need the headline items.**

The marketplace guidance in the plugin-dev plugin's command-development skill names five Quality Standards: Complete, Tested, Secure, Performant and Ethical. You'll find them in the best practices summary at the end of `marketplace-considerations.md` in the GitHub repository anthropics/claude-plugins-official. They apply to Claude Code slash commands distributed through marketplaces. Quality Standards is the last of three groups of five principles in that summary, following Distribution Design and Marketplace Success.